**Q: Claude Code quit auto-compacting and showed me a "thrashing" error. I thought compaction just kept going as long as needed?**

It doesn't repeat without limit. Auto-compaction is how Claude Code frees context: it compacts the conversation into a summary as you approach the auto-compact window. Sometimes a single file or tool output is so large that the context refills immediately after each summary.

In that situation, Claude Code stops auto-compacting after a few attempts and shows an error instead of looping. The error therefore points to one oversized file or tool output. Running `/context` shows what is using space in the context window.